An electrician now knows his estimated tax payment and its due date, but he is unsure the money will be in the account that day. After the accountant packet is ready, the tax-prep skill in Anthropic's small-business plugin treats "cash forecast" as the natural next step, because the `cash-flow-snapshot` skill shows whether the estimated payment clears on its due date. It names two nearby options as well. "Close the month" (`/close-month`) keeps the next quarter's estimate on reconciled numbers, and "build me a report" (`report-builder`) tracks the tax set-aside over time. Claude is told to offer at most three follow-ups and to skip any offer the owner already declined in the session. If the electrician turned down a report earlier in the session, it is not offered again.